**Files the TypeScript Agent SDK copies when resuming from a `SessionStore`**

A `SessionStore` resume in the TypeScript Claude Agent SDK runs in a temporary config directory that holds the transcript loaded from external storage. The SDK seeds that directory from your real config directory with credentials, `.claude.json`, and your user `settings.json` (with a few keys stripped). Auth configured in settings, such as `apiKeyHelper`, therefore works on this path. Before Agent SDK v0.3.222, the TypeScript SDK copied only credentials and `.claude.json`.